**Q: If a call I log with /client-comms-log creates a due date, it goes into the deadline tracker automatically, doesn't it?**

Not automatically. In Anthropic's legal-clinic plugin (repository anthropics/claude-for-legal), the /client-comms-log skill tells Claude to offer the deadline command when a logged communication establishes a deadline:

```
/legal-clinic:deadlines --add
```

The skill's example of such a communication is "client said they need to respond by Friday". The instruction is to offer the command, which leaves the decision with the user. The skill has a second integration for end-of-semester work: when relevant, Claude is told to route to `/legal-clinic:semester-handoff` via `--summary`, the mode that condenses a case's communications log into one paragraph.